**Built-in safeguards of Claude for Law School Clinics**

Claude for Law School Clinics includes four safeguards in every output from every skill, according to the plugin's README:

- an AI-assisted label requiring student analysis and attorney review
- confidence indicators, `[UNCERTAIN: ...]`, where the skill is genuinely unsure, rather than guessing
- verification prompts naming specific things to fact-check before relying on the output
- ethical reminders calibrated to the task

They are designed to reinforce the clinical education model: "the student does the thinking, the plugin does the heavy lifting around it."